The spec for a data-cleaning agent includes a settings screen with a toggle labeled "Reasoning: on/off." The agent runs Claude Sonnet 5.6 on Managed Agents, and the front-end developer asks what the toggle should connect to.

The toggle should come out of the spec. In Managed Agents, adaptive thinking is always on, so there is nothing to enable and no off state. Adaptive thinking means that Claude determines for each request whether to think and for how long. Always on therefore doesn't mean a long deliberation at every step: Claude can think before the first tool call, after any result, or not at all. That suits agent work where the need changes from step to step.

The Messages API differs. There, `thinking: {"type": "disabled"}` turns thinking off on models that accept that value.